`prefix_mismatch_behavior: "drop_block"` is one of two remedies on the Claude API for kept turns whose thinking would fail the preserved-thinking prefix check, as happens after a client-written summary, a cut, or a pause after threshold compaction. The setting sits under `thinking.block_binding`, needs the `thinking-binding-controls-2026-08-01` beta header, and must go on every request that includes those turns. The alternative is to remove the turns' `thinking` and `redacted_thinking` blocks and leave their other blocks in place. On a model such as Claude Fable 5.1, both routes mean Claude reads the turns without that thinking, and output tokens can increase.